After a coordinator agent has delegated to several subagents, an application may want to find their threads, check one, and archive one that is no longer needed. With Claude Managed Agents (beta) in the Python SDK, those steps look like this:

```python
threads = client.beta.sessions.threads.list(session_id)
thread = client.beta.sessions.threads.retrieve(thread_id, session_id=session_id)
client.beta.sessions.threads.archive(thread_id, session_id=session_id)
```

Over HTTP, the first step is `GET /v1/sessions/{sid}/threads`, the second adds the thread ID as `GET /v1/sessions/{sid}/threads/{tid}`, and the third is a `POST` to `/v1/sessions/{sid}/threads/{tid}/archive`. Here `{sid}` stands for the session ID and `{tid}` for the thread ID.